Managed Agents offers no support for service tiers, the legacy Claude API feature made up of Priority Tier, Standard and Batch. For a developer, the practical result is that work built on Managed Agents cannot be served at Priority Tier, even when the organization still holds a capacity commitment. The Messages API is where service tiers are available, on select models, and Priority Tier there depends on a commitment that Anthropic has stopped selling.